To see what a background task has produced, Claude in Claude Code reads that task's output file using the `Read` tool. Versions before v2.1.277 included a separate tool for fetching a background task's output, and v2.1.277 removed it. That discontinued tool was called `TaskOutput`, and reading the output file has taken over its role.